The Developer API key is the kind of API key that a program uses to call Claude through APIs such as Messages, Files and Managed Agents. In the Claude Console it appears under the shorter name "API key", and these keys are listed on the **API keys** page. Credentials for managing an organization are no substitute: an Admin API key can't call Claude, and neither can a token whose only scope is `org:admin`.